August 2023 is the earliest knowledge cutoff, or training data end date, among the Claude models for which the Claude Help Center gives one, and it belongs to Claude Opus 3. The next earliest is July 2025, for Claude Haiku 4.5. A user asking Opus 3 about an event from 2024 or later is asking beyond its training data and may receive inaccurate information.